`title` is an optional string on `PromptArgument`, the Model Context Protocol (MCP) 2026-07-28 type for an argument a prompt accepts. It is intended for user interfaces and end-user contexts, written so that people unfamiliar with domain-specific terminology can still understand it. If an argument omits `title`, its `name` should be displayed instead. The schema states one exception to that fallback, and it concerns the `Tool` type: there, `annotations.title` takes precedence over `name` when it is present.